**Loading two PDFs as separate document lists in LlamaIndex**

Lyft's 2021 10-K SEC filing comes in at 238 pages and Uber's at 307 when the Claude Cookbook's Python recipe SubQuestionQueryEngine (March 1, 2024) reads them for use with Claude Opus 5.5. The filings stay in separate variables because each PDF has its own load call. LlamaIndex's `SimpleDirectoryReader` class, found in `llama_index.core`, performs the reading.

```python
from llama_index.core import SimpleDirectoryReader
uber_docs = SimpleDirectoryReader(input_files=["uber_2021.pdf"]).load_data()
print(f"Loaded Uber 10-K with {len(uber_docs)} pages")
```